A web app inside the Zoom client has an API category for each of several common jobs. To learn about the meeting, the user or the participants, it uses Context APIs. Sharing the app, inviting participants and opening URLs fall under Meeting Actions. Virtual backgrounds, camera listing and recording control are Media Controls, while expanding the app, notifications and popout are UI Controls. Responding to meeting state, participants, sharing and more is done through Events. The Zoom plugin's `zoom-apps-sdk` skill lists all five as parts of the Zoom Apps SDK, `@zoom/appssdk`.